A nightly backup job at a car-rental software firm saves a copy of each uploaded version of its invoice-formatting package for Claude. When the firm starts reaching Claude through Microsoft Foundry, the developer checks whether the package and the backup job will both carry over.

The package is an Agent Skill, a set of instructions and resources that Claude uses when relevant. On Microsoft Foundry, Agent Skills are available through the Messages API for all models, with two limits. They work only on deployments hosted on Anthropic, and the skill version download endpoint is not supported:

```
GET /v1/skills/{skill_id}/versions/{version}/content
```

Invoice requests can proceed on a deployment hosted on Anthropic by listing the Skill's `type` and `skill_id` in `container.skills` and including the code execution tool. The backup job relied on that endpoint, so the developer keeps the Skill's original files in version control instead.